**Telling one kind of reply from another**

Jonas runs a single handler that logs every JSON reply his automation gets back. He has been guessing what each reply means from the URL that was called, and the guessing code keeps growing.

For removals of stored secrets there is a direct signal. When a vault credential is deleted through the Claude API's beta Delete a Credential endpoint, the reply is a `BetaManagedAgentsDeletedCredential` object, and its `type` field has the value `"vault_credential_deleted"`.

```python
if body["type"] == "vault_credential_deleted":
    print("Removed", body["vault_credential_id"])
```

In this Python snippet, `body` is the parsed JSON reply from `DELETE /v1/vaults/{vault_id}/credentials/{credential_id}`. Jonas matches on that exact string, lowercase with underscores, and drops the URL inspection for this case.